**Overnight, my Claude integration paused for a while, and when it resumed the API answered 404 with a code about a missing thread. Should I just retry the same request?**

Send a different request instead. You're using message threads, a beta feature of the Claude Messages API in which the API keeps the conversation and each later request carries only the new messages. If the 404 error has `error.details.error_code` set to `thread_not_found`, send the full conversation again and start a new thread.

That recovery works only if your application has its own copy of the conversation, so keep one even though the API stores the thread. Threads are best-effort and short-lived. Plan for expiry 5 minutes after the last response that the API stored. The API deletes every thread no more than 1 hour after its last use.